A recipe-app developer wrote terse instructions for converting ingredient lists and tried them only with Claude Opus. He now plans to serve some traffic with Claude Haiku and assumes the same text will carry over unchanged.

His instructions are an Agent Skill, a package built around a `SKILL.md` file. Skills act as additions to models, so their effectiveness depends on the underlying model. A Skill should be tested with all the models it will be used with, because what works perfectly for Claude Opus might need more detail for Claude Haiku.

Before switching any traffic, he should run real conversion requests through both models with the Skill in place. Where Claude Haiku needs more guidance, he adds detail, then checks that the text does not over-explain for Claude Opus. The aim for a Skill shared across models is instructions that work well with all of them.